**Q: I send `type: "user.message"` as a string to Claude Managed Agents from Ruby, so I assume the events coming back use strings too?**

A: They don't. On events that you receive, the Ruby SDK gives you `event.type` as a Symbol, so the value to match is `:"agent.message"`. A comparison against the string `"agent.message"` won't match. The quotes in the Symbol literal are needed because the name contains a dot.

Two related fields follow the same convention, the permission verdict on a tool call and the reason a session went idle:

```ruby
event.type == :"agent.message"
event.evaluated_permission == :ask
event.stop_reason.type == :requires_action
```

The hashes that you pass to `client.beta.sessions.events.send_` are written with strings, such as `type: "user.tool_confirmation"` and `result: "deny"`. When reviewing a stream loop, check that every comparison on the receiving side uses the Symbol form.